# Troubleshooting: missing controls under a centered prompt box

These entries apply to the Code tab of Claude Desktop when a new session shows the prompt box in the middle of the window. That layout normally has two controls under the prompt box: the folder menu comes first and the **Runs on** menu comes second.

**Symptom: the Runs on menu is not there.**
Open the folder menu and switch away from the environment you selected, which brings the menu back. How you switch depends on where you want Claude to run:

- For your computer or the cloud, select **Open a folder** and choose a folder.
- For an SSH machine or a WSL distribution, select its name under **Environments > Other machines**.

**Symptom: Branch and Worktree don't appear.**
Look at the bottom of the **Runs on** menu, where the **Branch** option and the **Worktree** switch are located. They come with two conditions: you selected one folder, and that folder is a local Git repository. Check your selection against both.

**Symptom: Runs on offers Local and Cloud, but you need an SSH or WSL target.**
SSH connections and WSL distributions are one level down, in the **Other machines** submenu of **Runs on**.

**Symptom: you can't find your repositories or saved environments.**
Both are in the folder menu. Alongside recent folders and **Open a folder**, it has a **Repositories** submenu for cloud sessions and an **Environments** submenu for saved environments.